Claude Tag settings are inherited by default. A Slack channel takes them from its workspace and from the organization's Slack defaults, and an organization owner sets those defaults in claude.ai. When working with the Claude Tag API, a beta limited to Claude Enterprise organizations, leave a setting alone if the channel should follow the inherited value.